**My older MCP server code assumes a sampling result always has exactly one content block. Is that still a safe assumption?**

It isn't, following the Model Context Protocol proposal SEP-1577 (created 2025-09-30). That proposal made both `CreateMessageResult.content` (the response to `sampling/createMessage`) and `SamplingMessage.content` (a message in the request) accept either a single content block or an array of them. The `result.content` change was acknowledged as backwards incompatible, but it is required to support parallel tool calls. The matching change to `SamplingMessage.content` makes a tool loop much more natural to write. Update your code to handle both the single form and the array form. As SEP-1577 is a historical record, confirm the exact types in the current MCP specification.